**Enforcing custom containers and VMs for Claude Code**

Custom containers and virtual machines isolate the entire Claude Code process, but Claude Code does not enforce their use by itself. An organization that wants to make them mandatory takes two steps. First, it distributes Claude Code through the approved image. Second, it uses its device management or software allowlisting tools to prevent Claude Code from being installed outside that image.